# How to capture evidence when Claude Desktop switches to the built-in Auto mode check

Use these steps when you administer Claude Desktop behind an LLM gateway and need to know why the model provider's Auto mode review returned no verdict, meaning no decision on an action. They cover the period in which Claude Code's built-in safety check can still take over, which ends for all organizations on February 16, 2027.

1. **Ask where the user was working.** The words **Auto mode switched to its built-in safety check for this session** appear in two forms. In a Code session on the device they are the title of a card, and the turn doesn't proceed until the user selects **Continue**. In a task, a scheduled task in Code, or a Code session on an SSH host they are a notice, and nothing pauses.
2. **Have the user select Continue** on any card that offers it.
3. **Export the report right away.** The user goes to **Help > Troubleshooting > Generate Diagnostic Report** and selects **Export to file**.
4. **Check for SSH.** A Code session on an SSH host leaves its Auto mode lines out of this report, so run your test in a session that isn't on an SSH host.
5. **Change the gateway, test again, and export a new report.**

Don't judge the second test by whether the card appears. Once a user has selected **Continue**, Claude Desktop keeps the card hidden for 24 hours in that user's sessions on the same computer. A retest within that window can show no card even though the gateway still isn't delivering verdicts, so the diagnostic report is the evidence to rely on.